Model IDs such as `claude-opus-4-8` have to match a real Claude model exactly when they are sent in a Claude API request. An ID that was guessed, or built by hand from a naming pattern, causes an API error if it is incorrect. Where a model has an alias, the alias is the preferred ID to use. Developers who need the latest valid IDs can query the Models API, the part of the Claude API that lists models, instead of inferring an ID from a friendly name like "Claude Opus 4.8".